A project coordinator spends most of Monday chasing colleagues for status updates before the weekly ticket meeting. Cyera had a similar meeting, at least an hour each week going through tickets, and Joe Tustin, its Principal Technologist for Applied AI, described how Claude changed it. Now everyone has an Asana agent. The person who manages the Asana call has her own agent, which goes out to everyone else's agents and makes sure everything is up to date. Tustin said the call runs much more smoothly as a result and that it saved her around 12 hours a week. In his words, "Communication is flowing, and Claude's doing that heavy lifting."